The held-away alts read in the pre-meeting skill of Claude for Financial Advisors is a subagent read of an alternative-investments platform such as CAIS or iCapital. It has no review window, because it reads holdings as they stand. Its schema has three fields: how many alternative investment positions are held for the household; the platform's own total value for them, with the as-of date of each figure; and upcoming capital calls, each with its amount and due date.